**Q: If I hook the stub accounting plugin up to Claude, what sorts of things does it have delete tools for? I like to know that before I add anything.**

The Claude marketplace listing for stub shows ten tools whose names begin with `delete_`:

- `delete_client`
- `delete_clients_bulk`
- `delete_document`
- `delete_document_line`
- `delete_expense`
- `delete_income`
- `delete_journal_entry`
- `delete_message`
- `delete_product`
- `delete_supplier`

Judging by the names, deletion covers clients, documents, document lines, expenses, income, journal entries, messages, products and suppliers. Clients appear twice, once in `delete_client` and once in `delete_clients_bulk`, which is the only one of these ten with "bulk" in its name. Documents and document lines also have separate tools.